**Configuring a live stream or a share in the Zoom Video SDK for Linux**

An RTMP URL, a stream key and a broadcast URL are the three values that describe a live stream in the Linux Zoom Video SDK. They are written to `streamUrl`, `streamKey` and `broadcastUrl` in `ZoomVideoSDKLiveStreamParams`. Share options are kept apart from these and consist of two true-or-false fields, `isWithDeviceAudio` and `isOptimizeForSharedVideo`, which belong to `ZoomVideoSDKShareOption`.

```cpp
void configure(ZoomVideoSDKLiveStreamParams& live, ZoomVideoSDKShareOption& share,
               const zchar_t* rtmp, const zchar_t* key, const zchar_t* broadcast) {
    live.streamUrl = rtmp;
    live.streamKey = key;
    live.broadcastUrl = broadcast;
    share.isWithDeviceAudio = true;
    share.isOptimizeForSharedVideo = false;
}
```